**Ruby: can the schema just be a hash?**

*My schema comes from a file, so there's no Ruby type behind it. Must I build one before the Claude Ruby SDK will enforce the shape?*

No type is needed. Structured outputs make Claude's response match a JSON schema, and the Ruby SDK takes that schema as an ordinary hash. Pass `output_config` to `client.messages.create`, with a `format` hash holding `type: "json_schema"` and your `schema`:

```ruby
response = client.messages.create(
  model: Anthropic::Model::CLAUDE_OPUS_5_6,
  max_tokens: 1024,
  messages: [{ role: "user", content: "Extract the name: John Smith wants a demo." }],
  output_config: {
    format: {
      type: "json_schema",
      schema: {
        type: "object",
        properties: { name: { type: "string" } },
        required: ["name"],
        additionalProperties: false
      }
    }
  }
)
```

Check the loaded schema before sending it: each object needs `additionalProperties: false`, and keywords outside JSON Schema, such as OpenAPI's `nullable`, should be removed.